Amazon Bedrock (bedrock-runtime) offers Claude's browser use tool through the Messages API. The tool lets Claude navigate, read, and interact with webpages in a browser that your application runs. Thirteen models support it on this platform: Claude Fable 5.2, Claude Mythos 5.2, Claude Fable 5.1, Claude Mythos 5.1, Claude Fable 5, Claude Opus 5.6, Claude Opus 5.5, Claude Opus 5, Claude Opus 4.8, Claude Sonnet 5.6, Claude Sonnet 5.5, Claude Sonnet 5, and Claude Haiku 5.5. A request turns the tool on with a `browser_toolset_20260801` entry in `tools`.